`IZoomVideoSDKRawDataPipe` is the Zoom Video SDK for Linux type through which an application receives another participant's stream. You take an `IZoomVideoSDKUser*` from a callback such as `onUserJoin`, call `GetVideoPipe()` on it, and subscribe with a resolution and a delegate, the object that receives the data. `GetSharePipe()` returns the equivalent pipe for that user's screen share, and it is subscribed to the same way.

```cpp
IZoomVideoSDKUser* user = /* get from onUserJoin */;
IZoomVideoSDKRawDataPipe* pipe = user->GetVideoPipe();
pipe->subscribe(ZoomVideoSDKResolution_720P, videoDelegate);

IZoomVideoSDKRawDataPipe* sharePipe = user->GetSharePipe();
sharePipe->subscribe(ZoomVideoSDKResolution_720P, shareDelegate);
```